**Why the SDK asks for an Okta token again**

Anthropic access tokens obtained through Workload Identity Federation are short-lived, so a long-running workload goes through repeated exchanges with the Claude API. As the current access token approaches expiry, the Anthropic SDK calls back into the workload's code for an identity token. That code should answer with a new Okta token on every call instead of an indefinitely cached copy. The callback is the token provider, and this behavior applies in SDKs whose identity-token option takes one, such as `identity_token_provider` in Python.